Marketers at an outdoor apparel brand mostly chat with Claude, while the e-commerce engineers mostly code with it. A developer building a per-person activity view for department heads expects to stitch together a separate feed for each group.

Because the brand is a Claude Enterprise organization, user activity data from the Claude Enterprise Analytics API covers both groups with daily metrics for each user. For chat, it reports conversations, messages, projects, files, and artifacts. For Claude Code, it reports sessions, commits, pull requests, lines of code, and tool actions. It also covers Chat and Cowork unified, the experience that brings Cowork's features into claude.ai chat, with chat activity and Cowork sessions, as well as other Claude products. The developer calls the API with an Analytics API key carrying the `read:analytics` scope, created by the primary owner.